**Q: If I give Claude detailed instructions in one chat, they carry over to my next conversation, right?**

Instructions typed as a prompt do not. Anthropic's "Skills explained" guide (March 5, 2026) defines prompts as the natural-language instructions a user gives Claude during a conversation and describes them as ephemeral, conversational and reactive: the user supplies context and direction in the moment. Prompts are the primary way of interacting with Claude, but they don't persist across conversations. For repeated workflows or specialized knowledge, Anthropic suggests capturing the prompt in a more lasting form. One option is a Skill, a folder of instructions and resources that Claude loads when relevant. The other is project instructions, which apply to all conversations inside a Claude Project.